# Design note: managing context in a long research agent

**Problem.** A deep-research question on the Messages API can issue 50+ fetches. The design below, taken from the Claude Cookbook agentic search harness of June 25, 2026 (Python, `claude-sonnet-5-5`), controls what enters the context and how hard the model works.

**Keep page bodies in the sandbox.** Programmatic tool calling, in which the model calls `web_search` and `web_fetch` from Python that it writes in a `code_execution` sandbox, is the biggest single efficiency lever. Direct calls would place every fetched page in context, while sandboxed calls let the model read there and bring out only the parts it needs.

**Keep raw results out of the response.** Both web tools are declared with `"response_inclusion": "excluded"`, so their results stay in the sandbox. The remaining content of a response still round-trips through the loop with `model_dump()`: thinking, text, `server_tool_use`, code-execution results and compaction.

**Set the level of work per request.** Four request-level parameters govern effort and context management: thinking, effort, task budget and compaction. The first three are configured like this:

```python
THINKING = {"type": "adaptive"}
OUTPUT_CONFIG = {
    "effort": "max",
    "task_budget": {"type": "tokens", "total": 3_000_000},
}
```

Compaction, the fourth, happens on the server. At a trigger threshold, a separate model call summarizes the history and the agent carries on from that summary.

**Beta dependencies.** Two of the four parameters belong to Messages API betas that the harness turns on: `task-budgets-2026-03-13` for the task budget and `compact-2026-01-12` for server-side compaction.